The Legal Builder Hub cold-start interview (anthropics/claude-for-legal) asks about team size: solo, small team of 2-5, or large legal department. The answer feeds the mode default in `allowlist.yaml`, the file the installer reads before fetching anything. Solo and small teams get permissive, while midsize, large, in-house and government users get restrictive. Restrictive refuses unknown sources until they are added, and permissive flags them and asks before installing. The skill tells Claude to confirm the mode and never write permissive without explicit user consent.